**We have a PKI team, so I figured we ought to use our own certificates for the Claude Enterprise MCP tunnel by default. Single cluster, Helm. Agree?**

Not by default. Use a setup token, which lets the tunnel stack's setup component create and add the certificate authority (CA), unless one of these four conditions applies:

- The deployment can't be given a setup token or access to `api.anthropic.com`.
- The CA key must stay out of the deployment.
- You deploy with `kubectl apply` or Kustomize.
- Several clusters must share one CA.

One cluster deployed with Helm clears the last two, so check the first two. If neither applies, choose the setup token. If the CA key has to stay outside, you need your own server certificate, not just your own CA.